# One hire, stage by stage, with Anthropic's HR Plugin

This timeline follows a single hire through the parts of Anthropic's HR Plugin (`human-resources` in the `anthropics/knowledge-work-plugins` repository) that apply at each point. Skills are domain knowledge that Claude draws on automatically, and slash commands are workflows that the user invokes.

**Stage 1: Finding candidates.** The `recruiting-pipeline` skill tracks and manages the pipeline across four stages: source, screen, interview and offer. A Chat integration such as Slack or Teams supports candidate coordination.

**Stage 2: Interviewing.** The `interview-prep` skill builds structured interview plans made up of competency-based questions, scorecards and debrief templates. Connecting a Calendar tool, for example Google Calendar or Microsoft 365, enables interview scheduling.

**Stage 3: Making the offer.** The user runs the command below and states the role, level, location and comp details.

```
/draft-offer
```

The command drafts an offer letter covering compensation details, start date and terms, and the draft includes an equity breakdown and a benefits summary. An Email integration, such as Gmail or Microsoft 365, is the category listed for offer letters and candidate communications.

**Stage 4: Preparing the first week.** Given the new hire's name, role, team and start date, the next command takes over.

```
/onboarding
```

It returns four things: an onboarding checklist, a first-week calendar, a tool access list and a buddy assignment template. The Calendar integration also serves the onboarding calendar, and the Chat integration covers team announcements.

The Chat, Calendar and Email integrations are MCP connectors, and they are optional at every stage.